A support-ticket router sets `tool_choice` to `any` so that Claude always calls a routing tool. After a refusal, it attaches the partial answer to the retry, adds the refusal's token, and receives a 400:

```text
fallback_credit_token: the appended-assistant retry form is not available for requests with a forced tool_choice; resend the original request body (without the appended assistant message) to redeem this token.
```

In fallback credit, a Claude Platform beta enabled with `fallback-credit-2026-07-01`, appending the assistant message is one of two retry forms. That form is unavailable when `tool_choice` is `any` or `tool`. It is also unavailable when the request set `output_config.format`, which returns a similar error that begins the same way. In both cases the fix is to resend the original body without the assistant message.

If server tools also ran before the refusal, neither form works, and the token should be discarded.